**Who draws the video in a Windows Zoom Video SDK app?**

An app built on the Zoom Video SDK for Windows can either hand the SDK a window handle (HWND) and let it do the drawing, or take delivery of YUV420 frames and render them in its own code. Quality, performance and capabilities all depend on that decision. The first path is called the Canvas API and the second the Raw Data Pipe. Both are laid out in "Canvas API vs Raw Data Pipe", a concept page in the Zoom plugin, a partner-built plugin kept in Anthropic's knowledge-work-plugins repository on GitHub.